Keiko, an engineer at a chain of bakeries, has written Python that opens a working space for her data analyst agent and mounts last month's sales file. What she still needs is a way to hand over the actual request, "Which stores are slipping?"

In Claude Managed Agents, a session gets its task through an event. Keiko sends a `user.message` event to the session's ID with the beta `client.beta.sessions.events.send` method of the Anthropic Python SDK:

```python
question = "Which stores are slipping?"
client.beta.sessions.events.send(
    session.id,
    events=[{"type": "user.message", "content": [{"type": "text", "text": question}]}],
)
```

Here `session` is the object returned by `client.beta.sessions.create`. The `events` argument is a list, and the event's `content` is a list of blocks, in this case one text block. The agent starts working immediately once the event is sent. The Claude Cookbook's Slack data analyst bot sends each Slack question this way.